The file `failure-modes.md`, part of the clinical-note-extract skill in Anthropic's anthropics/healthcare repository, calls itself "the evidence catalog" for the skill's extraction rules. It records the failure that each rule prevents when structured data is pulled from clinical notes. The file tells readers to consult it when deciding whether a rule can be relaxed for a particular use case, and it gives its expected answer in parentheses: "usually: no".